The context window of a Claude model is all the text that the model can reference when it generates a response, and the response itself is part of that text. It serves as the model's "working memory." The term does not refer to the large corpus of data the model was trained on, which is a different thing. On the Claude API, the window holds the conversation history together with the new output being produced.